Marisol maintains a document-storage product whose remote MCP server already runs as a connector in Claude. Her customers keep asking for two things: they want to tell Claude "put this PDF in my Contracts folder," and they want to ask for a monthly export without leaving the conversation.

File transfers for Claude connectors cover both requests. An upload lets a tool on her MCP server receive a user's file from Claude, so her save-to-folder tool gets the PDF. A download lets a tool return a file to Claude, so her export tool hands back the export. She can build uploads, downloads, or both.

She starts by checking the requirements for her connector, server, storage, and account, and then advertises the extension that file transfers use, `io.modelcontextprotocol/files`. The extension is experimental, so she should expect breaking changes.